The Orion plugin is an integration listed in the Claude marketplace by Orion Advisor Solutions. It connects Claude to two Orion products: Orion Connect, the company's portfolio accounting solution, and Redtail, its CRM (customer relationship management system). Orion states that the connection exists so that advisors can move from question to answer without leaving the conversation, with portfolio data and CRM records brought together in Claude.